Priya manages a sales team whose members have had Claude build quarterly slide decks and pricing spreadsheets inside their chats. She assumed the company-wide download would hold those files, and she was surprised when the Primary Owner's copy had none of them.

Claude organization data exports for Team and Enterprise plans don't include the Word, Excel, PowerPoint, or PDF files that Claude creates. To keep them, each user downloads the files from the chat while they're available, so Priya should ask her team to save the decks and spreadsheets that way. If her company is an Enterprise organization that uses the Compliance API, it may also be able to retrieve the files through that API.